**Side by side: the platform case and the cloud provider case for Claude Opus 5.6**

Claude Opus 5.6 requires 30-day retention unless an organization qualifies for zero data retention. For holders of legacy zero data retention (Legacy ZDR), four cases are tried in order and the first match governs: platform, cloud provider user, organization with an account team, organization without one. A company that both serves its own customers with Claude and uses a cloud provider therefore follows the platform rules.

| Question | Platform offering Claude to its customers | Cloud provider user |
| :-- | :-- | :-- |
| Who confirms eligibility? | The account team | The account team; on Amazon Bedrock, AWS can too |
| When are the Platform Zero Data Retention terms needed? | By default | Before a promptable offering uses the model |
| When can they be skipped? | Earlier signed terms cover the model, or the account team confirms there are only non-promptable offerings | Earlier signed terms cover the model, or the use is internal or non-promptable and the Anthropic account team has confirmed eligibility |

Skipping the terms never excuses a platform from having its eligibility confirmed. A cloud provider user whom Anthropic hasn't confirmed as eligible runs Claude Opus 5.6 with 30-day retention.

The third case, an organization with an account team, handles terms as the cloud case does: nothing further to sign for internal use or non-promptable offerings after confirmation, and the Platform terms first for promptable ones unless earlier terms cover the model.

None of this applies to requests that use Enterprise Frontier Safeguards or to apps that use App Attest. Requests under the Cyber Verification Program might fall outside confirmed eligibility.